**Q: Which Zoom Apps SDK calls change what's on screen? I need a custom video layout, a bigger panel and a way to alert the user.**

The zoom-apps-sdk skill in the partner-built Zoom plugin (anthropics/knowledge-work-plugins repository) names a method for each. `runRenderingContext()` starts the Layers API, Zoom's interface for custom rendering, in either immersive mode (custom video layouts) or camera mode (virtual camera overlays). `expandApp({ action })` expands or collapses the app panel. `showNotification()` shows a notification in Zoom. For the custom layout, immersive mode replaces gallery view:

```javascript
// Start immersive mode - replaces gallery view
await zoomSdk.runRenderingContext({ view: 'immersive' });

// Exit immersive mode
await zoomSdk.closeRenderingContext();
```

List each of these methods as a capability in `config()`, since unlisted APIs throw an error.